An engineer maintaining an internal handbook assistant already sends the handbook to Claude as a document block through the Claude API. He has been adding "please quote the handbook" to every prompt and parsing quotation marks out of the reply, which breaks often. He wants to know the smallest change that gets proper source references.

The citations feature needs two new fields on the document block. In Python they look like this:

```python
"title": "handbook.pdf",
"citations": { "enabled": True }
```

The `title` field gives the document a readable name. The `citations` field, set to `{"enabled": True}`, tells Claude to track where it finds information. Both sit in the document block beside `type` and `source`. With them in place, Claude's response includes structured citation data, so his quotation-mark parser is no longer the way to find the supporting text.